A fishing-charter booking company is writing a teardown runbook for the Claude Managed Agents resources it manages in Terraform. The draft says, "Destroy deletes everything." That sentence is only half right.

With the Anthropic Terraform provider (in beta), `terraform destroy` treats the two resources differently:

- `anthropic_beta_environment`, the isolated cloud container where an agent's tools run, is deleted.
- `anthropic_beta_agent`, the bundle of model, system prompt and tools, is archived rather than deleted.

Neither outcome happens while deletion protection, which is on by default, remains active; `terraform destroy` just stops with an error. The runbook should therefore list adding `deletion_protection = false` to both resource blocks and running `terraform apply` first. Its last line can then read: "Run `terraform destroy`, which deletes the booking agent's environment and archives the agent itself."